A recipe-planning app stores chat history in its own database. To keep requests small, the developer saves only the visible text of Claude's replies and rebuilds the conversation from that. The app runs on Claude Sonnet 5.5.

That shortcut drops the thinking blocks, the parts of an assistant turn that hold the model's thinking. On models with preserved thinking, which include Claude Haiku 5.5, Sonnet 5.5, Opus 5.5 and Fable 5.2, dropping them can fail the request or cost more output tokens. The app should store each assistant turn whole and send it back exactly as received.

Compaction, which replaces earlier history with a summary, is a separate case. Turns kept after a compaction's summary follow their own rules about when to send thinking back and when to remove it, and the request can still fail. If the app adds compaction, the developer needs to apply those specific rules to the kept turns.